**`defineSlideMaster()` in `pptxgenjs`**

`defineSlideMaster()` creates a slide layout, not a master, according to the `pptx` skill in Anthropic's anthropics/skills repository. Each call to this `pptxgenjs` method produces one `slideLayoutN.xml` file, and those layouts sit under a single master that cannot be changed. The skill tells Claude to call them layouts when talking to the user, even though the method has "master" in its name.